**Setting up Claude to reach Messages and Apple Notes**

Elena, a wedding florist, saw a colleague ask Claude to read a client's texts and file the details in a note. She wants the same thing on her Mac but has never installed a Claude app and doesn't know where to begin.

Connecting Claude to Messages and Apple Notes requires downloading Claude for Desktop. The connections are extensions of that desktop app on a Mac, and they are installed as follows:

1. Download Claude for Desktop.
2. In the desktop app, open Settings.
3. Search for "Extensions" and click it in the results.
4. Click "Browse extensions".
5. Install "Read and Send iMessages" and "Read and Write Apple Notes".

The first extension lets Claude read Elena's threads and send replies, and the second lets it save notes. She needs both for turning a client conversation into an organized note.